Kenji, a graduate student, has added a multi-stage project plugin to Claude and is looking at a list of similarly named pieces. He has an idea for a lab-scheduling tool and doesn't know which piece to start with.

In the Aqua plugin from the Claude marketplace, the piece named simply `aqua` is the place to begin. The listing calls it the entry point and router for the staged AQUA workflow, AQUA being short for AI-powered Quality & Unified Application Engineering. It is meant for use when the user says "aqua" or wants to start a new project from an idea, among other cases. Kenji's situation matches the second case, and he can also meet the first by typing:

```
aqua
```

The other listed pieces, such as `aqua-discover` and `aqua-deploy`, each handle a particular stage.